An immunologist moving into a neighboring field doesn't know what counts as a strong result there or whether tool-building papers get any respect.

Phase 8, Literature Benchmarking, of the Optimization Function Selection reference in the scientific-problem-selection skill (Anthropic's bio-research plugin) instructs Claude to use PubMed to benchmark impact in the user's area. Searches should cover three kinds of material. Impact exemplars are papers the user considers high-impact: which framework they used, implicitly or explicitly, how they scored on its axes, and what made them successful. Analogous projects use similar approaches or systems: how they were evaluated, what impact they achieved, and what their framing teaches. Field expectations concern what is typical: whether basic science papers are common, whether technology development is valued, and what level of impact is "good enough." The third kind speaks directly to her question about tools.